`connector_tool` and `connector_scope` are two resource kinds in the `anthropic_beta_rbac_role_permissions` data source of the public beta Anthropic Terraform provider, and each has its own `action` values. A `connector_tool` grant carries a tool-access action, which is either `use` or `always_allow`. A `connector_scope` grant carries the scope action `grant`, meaning that the role may receive the named OAuth scope when tokens are minted for the connector.